A 700k-word archive shows why a token count alone does not settle whether text fits. Older Claude models hold about 750k words in 1M tokens, so the archive would come in under that amount. Where 1M tokens equals roughly 555k words or 2.5M Unicode characters, it would exceed it. The smaller ratio belongs to the current tokenizer, which Anthropic introduced with Claude Opus 4.7.